`auth_method` is an optional, nullable field on the `sso_login_succeeded` activity in the Claude Compliance API feed (`GET /v1/compliance/activities`), the activity that records a successful SSO (single sign-on) sign-in. It gives the method the user used to authenticate, and its values are "sso" and "unspecified". The field may be absent on activities recorded before it was introduced.

```json
{"type": "sso_login_succeeded", "auth_method": "sso"}
```